**Where does the budget comparison happen in the expense example?**

*I was going through the team expense demo in the Claude Cookbook. What does `get_custom_budget` need as input, and who checks whether someone overspent?*

The tool takes a single `user_id` input, such as `{"user_id": "ENG003"}`, and checks whether that employee has a custom travel budget exception. The comparison happens in code. The example, published November 24, 2025, uses Programmatic Tool Calling (PTC) on the Claude API, where Claude writes code that calls tools from the code execution environment. There, claude-sonnet-4-6 wrote Python that parsed each result and read the budget:

```python
budget_info = json.loads(budget_results[i])
actual_budget = budget_info['travel_budget']
travel_total = exceeded_amounts[emp_id]['travel_total']
```

The script then compared each employee's travel total with the `travel_budget` value inside the code execution environment.